Raising effort or letting a task run through many consecutive tool calls makes Claude Fable 5.1 and other supported models write fewer notes about what they found and what comes next. To offset this, tell Claude when a note is wanted. A Python SDK request can ask for one at every step:

```python
system="Before each tool call, say what you found and what comes next.",
```

Naming specific points, like ahead of the first call and at the finish, also works. The system prompt is where requests for more progress updates (beta display setting, Messages API) begin.